**Get Artifact Activity (Claude Analytics API)**

Get Artifact Activity is an organization Analytics endpoint of the Claude API. It returns artifact-creation activity for a given day, broken out by MIME type, which is the label for an artifact's content format, such as `text/html`. It is called with GET:

```http
GET /v1/organizations/analytics/artifacts
```

Claude Code and Cowork artifacts report under `text/html` and are counted from 2026-08-17 onward. Earlier days contain claude.ai chat artifacts only.